An infrastructure lead assigned a teammate to connect the company's own storage bucket to its Claude organization. The teammate reports it as done, but she wants to know whether the bucket was merely registered or also switched on.

This feature is External Storage, a storage bucket that an organization owns and registers. The Claude Compliance API distinguishes its stages. `org_external_storage_created` records the registration of the bucket. `org_external_storage_activated` records that the organization activated it after the storage passed verification. `org_external_storage_deleted` records that the organization deleted its External Storage.

She looks for the activation, since a created record shows registration only:

```http
GET /v1/compliance/activities?activity_types[]=org_external_storage_activated
```

All three names can be passed together in the `activity_types[]` array.